`sandbox_egress_restricted` is one of the error codes that the Claude API's Delete External Key endpoint can return. It comes with HTTP status 403. The endpoint is `DELETE /v1/organizations/external_keys/{external_key_id}`, which deletes an external key config, and the code is found in the response body as the value of `error.details.error_code`.